Similar names have confused the developer of an auction-house cataloging tool, who treats both Google Cloud routes to Claude as interchangeable. Lot descriptions must be written quickly as items arrive, and the tool uses Claude Opus 5.5.

Fast mode supplies the speed (up to 2.5x higher output tokens per second, at premium pricing), but the two platforms cover it differently. Claude Models on Google Cloud (Anthropic managed) and Claude Models on Google Cloud (Google managed) both list Claude Fable 5.2, Claude Mythos 5.2 and Claude Opus 5.6 for the Messages API. Only the Anthropic managed platform adds Claude Opus 5.5 and supports fast mode in Managed Agents.

Keeping Claude Opus 5.5 on Google Cloud therefore means the Anthropic managed platform. On the Google managed one, the tool would switch to one of the three shared models, at fast mode prices that Google Cloud sets. Either way, Messages API requests set `speed: "fast"`.